Daniel, a DevOps engineer, tries to remove a group's Claude Code configuration and keeps getting `404`. He has triple-checked the URL and the group ID, and both look right.

A missing beta header is a likely cause. The Delete RBAC Group Claude Code Managed Settings endpoint is part of the beta Claude Code Managed Settings API for Claude Enterprise organizations, and every request to it has to carry this header:

```
anthropic-beta: ce-claude-code-managed-settings-2026-10-06
```

Leaving it off produces a `404`. So does calling from an organization that has not been enabled for this beta, even with the header present. Daniel should add the header, then confirm his organization is enabled. A group that simply has no settings also returns `404`, with the error code `rbac_group_managed_settings_not_found`.